Structured, high-performance prompts for Claude can be built by joining two techniques. One is chain of thought reasoning, and the other is markup that organizes the prompt. According to evaluation answers recorded in the Claude Cookbook guide "Retrieval augmented generation", dated July 2, 2024, that markup consists of XML tags, with `<thinking>` and `<answer>` given as the examples to use alongside the reasoning.